A library's reading-recommendation feature asks Claude for structured output, meaning a reply shaped to a Java class, here `BookList`. The developer streams the response, joins the text fragments and then parses the string into the class with her own code.

The Claude Java SDK removes that parsing step. `MessageAccumulator`, which builds the final message from streaming events, accepts the target class: `accumulator.message(BookList.class)` gives the typed message.

```java
MessageAccumulator accumulator = MessageAccumulator.create();
try (StreamResponse<RawMessageStreamEvent> streamResponse = client.messages().createStreaming(params)) {
    streamResponse.stream().peek(accumulator::accumulate).forEach(event -> {});
}
var typedMessage = accumulator.message(BookList.class);
```

In this code, `params` stands for the app's structured-output request. The accumulator is created and fed as in any other stream, and the class argument on the last line is what asks for the typed result. Another product would pass its own class in place of `BookList.class`.